**The Quality Register fallback in `ncr-writeup`**

The `ncr-writeup` skill in Claude for Manufacturing has a fallback for runs in which the Quality Register, the site's list of nonconformance reports (NCRs), cannot be updated. It shows the Quality page in the conversation along with the line "The Quality Register was not updated: [reason]." That page could not read the other rows, so it displays only the current NCR and states as much. It never prints an open count that it could not compute. The row itself still appears in the reply's summary table, marked not stored.